Kwame, a platform administrator, wants one simple rule for dozens of repositories: if someone's MCP server configuration is malformed, the Claude Code step in CI should fail.

For runs of `claude -p`, the non-interactive mode, with `--output-format stream-json`, the `system/init` metadata event supplies what he needs:

| Field | Contents |
| - | - |
| `mcp_servers` | MCP servers in the session, each with `name` and `status` |
| `mcp_server_errors` | `--mcp-config` entries skipped by config validation, each with `name`, `type`, and `message` |

A server that appears in `mcp_server_errors` is absent from `mcp_servers`, so scanning statuses in the first list won't reveal it. Claude Code omits the `mcp_server_errors` key when there are no errors. Kwame's gate can therefore fail on a non-empty array and print each entry's `name` and `message` for the repository owner.